An enablement manager, Wen, trained a sales team on Common Room and now wants a simple answer: out of all the reps, how many are really using it? The manager-report skill in the Common Room plugin covers this with a pair of metrics.

According to the skill, `repsActive` counts reps with any action or page view, and `repCount` counts the reps covered. Putting the two side by side gives Wen active reps out of total reps. Both use the empty grouping:

```
groupBy: []
```

`repCount` can also be grouped by `team`; the skill lists that extra option for `repCount` only. Because a single page view is enough to count, an active rep is not necessarily one who messaged or sent anyone. There is no per-rep grouping for adoption, so to check one rep Claude narrows the query with `memberIds`.